**`quietClient`: an Anthropic Java client built with `openTelemetry(false)`**

`AnthropicOkHttpClient.builder().fromEnv().openTelemetry(false).build()` produces an Anthropic Java SDK client with OpenTelemetry tracing switched off. The switch belongs to that one client, named `quietClient` below, so a second client in the same program can stay traced. Which client a call goes through then determines whether the SDK traces it.

```java
var quietClient = AnthropicOkHttpClient.builder().fromEnv().openTelemetry(false).build();
```